**Hi! My Claude Code sessions have huge contexts, yet `input_tokens` in our telemetry looks tiny. Are tokens going uncounted?**

They are most likely sitting in other fields. On Claude Code's `claude_code.api_request` OpenTelemetry event, `input_tokens` leaves out any tokens read from the prompt cache or written to it. Those have their own attributes: `cache_read_tokens` is the number of tokens read from the cache, and `cache_creation_tokens` is the number used for cache creation. A request that relies heavily on the prompt cache can therefore show a small `input_tokens` value, so look at all three fields together. Output is reported separately as `output_tokens`.